Mei, a data engineer, told Claude Code in her settings not to read her `.env` file. Later she noticed a line from that file in the output of a recursive search, and she wondered whether her rule was broken.

The rule was working within its reach. Read and Edit rules in Claude Code's `permissions.deny` setting, such as `Read(./.env)`, cover Claude's built-in file tools and some Bash commands, for example `cat .env`. They don't cover every route to a file. A command that reads files without naming them, such as `grep -r pattern .`, can still reach a matching file. So can a script that opens files itself.

For enforcement at the level of the operating system, Mei enables the Claude Code sandbox. Unless the sandbox blocks them, those other commands remain able to get at files that her deny rules match.